Dynamic content, hidden elements and complex web applications can be handled precisely when an agent has a structured view of page elements and their properties. Anthropic's browser demo README calls this direct DOM manipulation and counts it as an advantage over automation that relies on coordinates. It counts built-in web-specific actions as another, namely navigation, text extraction and form completion. Both claims describe the custom browser tool for Claude in `browser-use-demo`, a project in the `claude-quickstarts` repository.